**How can we check that nobody edited our Access Transparency events after the fact?**

*Our audit team reads Access Transparency events from the Claude Compliance API. Is there anything stronger than trusting that the record is intact?*

Yes. Use the Access Transparency transparency log, which is in beta. It gives your organization a cryptographic way to confirm that an event, once committed to the log, was neither removed nor altered. The Compliance API serves two kinds of material for this. Signed checkpoints are short statements that commit to everything in the log so far. Merkle proofs are hash-based evidence that ties an event, or an earlier checkpoint, to a checkpoint. You verify these on your side. The guarantee covers an event from the moment it is committed to the log.